**Own CA, need MCP tunnel setup to run again. Same switch in every deployment tool?**

No. For a Claude Enterprise MCP tunnel with your own certificate authority (CA), each tool has its own method:

- **Helm:** keep the release installed, apply the change, and put `--set setup.force=true` after `-f values.yaml`. A failed first install or failed upgrade has its own fix instead.
- **Argo CD:** set `setup.skip: false`, start a full sync, then change `setup.skip` back to `true`.
- **Docker Compose:** no token is needed, so run this on the first host only, from the deployment directory:

```bash
docker compose run --rm -T setup
```

If you got a new setup token, Docker Compose uses the command that prompts for the token instead. Research preview tunnels need release 3.0.0 or later.